**`limited` networking adds a session-level domain check**

`limited` is a networking setting for cloud environments in Claude Managed Agents (beta header `managed-agents-2026-04-01`), and an environment that uses it has a host list named `allowed_hosts`. When a session is created or updated in such an environment, the API compares the `allowed_domains` of the `web_search` and `web_fetch` tools with that list. An enabled web tool whose `allowed_domains` has an entry outside `allowed_hosts` makes session creation fail with a 400 error, and so does an update that adds such an entry.